**Can I share one fallback state object across my whole PHP app?**

*I added `RefusalFallbackMiddleware` to my Claude client and figured a singleton would be tidy.*

Scope it to the conversation, not the app. With `RefusalFallbackMiddleware`, the Anthropic PHP SDK's client-side retry for refused `->beta->messages` calls, you create one `BetaFallbackState` for each conversation and pass it in the request options under `fallbackState`:

```php
use Anthropic\Lib\Middleware\BetaFallbackState;

$state = new BetaFallbackState(); // one per conversation

$message = $client->beta->messages->create(
    model: 'claude-fable-5-2',
    maxTokens: 16000,
    messages: $messages,
    requestOptions: ['fallbackState' => $state],
);
```

Use the same `$state` for that conversation's turns and build a new one when another conversation begins. The model ID should be in your provider's form. This setup is meant for providers that lack server-side fallback support.